**Q: I've deployed plenty of SaaS tools and there's always something you can't take back. What are those settings in Claude Enterprise?**

Four settings are hard to undo and deserve extra care during a Claude Enterprise rollout:

- **Domain claiming** brings personal accounts on your email domain into your organization and can't be reversed once on.
- **Organization topology**, meaning how many organizations you run: merging or splitting later means re-provisioning every affected member.
- **Group structure**: most controls attach to groups, and changing a live IdP-group-to-role mapping shifts access for everyone it covers.
- **Data retention**: the period is changeable, but conversations deleted under a shorter window are gone for good.